**Reviewer flagged my PR because it never sets `prefix_mismatch_behavior`. Fewer parameters seems cleaner to me. Who's right?**

The reviewer. That field governs what the Claude API does when a replayed `thinking` block fails the prefix check, meaning the conversation before it was changed. There is no single default behind it: defaults differ by model and by surface. Unset, the check may only be recorded (`thinking_mismatch_allowed`), and a later request can get a 400 instead.

Choose a value for production, either `"error"`, which makes edits loud, or `"drop_block"`, which needs `adaptive` thinking. Then monitor the mismatch entries or the 400s. Note that without the `thinking-binding-controls-2026-08-01` beta the response has no `input_transformations` and drops are silent, so a quiet dashboard wouldn't show that the history is clean.